**Q: Why does Anthropic think people need to learn about AI now rather than later?**

Anthropic's argument, made in its August 20, 2026 post introducing Claude Academy, is that the need for everyone to understand how to use AI safely and effectively becomes more urgent as model intelligence continues to evolve. The company said AI education helps people accomplish more and also helps them make informed decisions about how they want AI to show up in their communities and workplaces. It added that learning to use AI will help individuals and organizations take advantage of potential benefits, such as reducing manual work, unlocking new ways of working, and upskilling in new areas, while mitigating some of the risk.